A pottery studio's glaze-recipe helper runs on `claude-sonnet-4-6`, and its developer wants to try other Claude models without losing the references back to the studio's recipe cards.

Those references come from `search_result` content blocks, a stable Claude Platform feature that lets Claude cite supplied text by its `source` and `title`. These models support the blocks:

- **Opus:** `claude-opus-5-6`, `claude-opus-5-5`, `claude-opus-5`, `claude-opus-4-8`, `claude-opus-4-7`, `claude-opus-4-6`, `claude-opus-4-5-20251101`
- **Sonnet:** `claude-sonnet-5-6`, `claude-sonnet-5-5`, `claude-sonnet-5`, `claude-sonnet-4-6`
- **Haiku:** `claude-haiku-5-5`, `claude-haiku-4-5-20251001`
- **Fable:** `claude-fable-5-2`, `claude-fable-5-1`, `claude-fable-5`
- **Mythos:** `claude-mythos-5-2`, `claude-mythos-5-1`, `claude-mythos-5`, `claude-mythos-preview`

The current model is covered, and so is any candidate picked from the list. The developer changes the `model` value in the Messages API request and keeps `"citations": {"enabled": true}` on every block, because citations are off by default.